**Q: A teammate mentioned that Zoom Contact Center has user templates. Can I manage those over the API, and if so, where?**

You can. The Zoom Contact Center API keeps them under the users path, as listed in the endpoint inventory of the Zoom plugin in Anthropic's knowledge-work-plugins repository. GET `/contact_center/users/templates` lists user templates (operation ID `ListUserTemplates`), and POST on that path creates one (`createAUserTemplate`).

An individual template is addressed at `/contact_center/users/templates/{templateId}`. GET reads it (`Getanusertemplate`), PATCH updates it (`updateAUserTemplate`) and DELETE deletes it (`deleteAUserTemplate`). These five operations are among the 22 in the Users tag.